To drive the merchant agent from anthropics/commerce-agents inside your own Python program, you build options and a toolset around a backend (the mock is the default), open a client from `claude_agent_sdk`, and await a turn. What comes back is the reply, the UI items to render and the sequence of tools used:

```python
options, toolset = make_options(backend=MyMerchantBackend())
async with ClaudeSDKClient(options=options) as client:
    result = await run_turn(client, "Mark down the slow movers", toolset=toolset)
    result.text          # the reply
    result.ui            # [{"component": ..., "payload": ...}] to render
    result.tool_calls    # tool names in call order
```

Both `make_options` and `run_turn` are imported from `merchant_agent_sdk`.